The output template of the use-case-triage skill, in the privacy-legal plugin of Anthropic's claude-for-legal repository, opens with a bottom line giving a one-sentence reason. It then restates the activity as Claude understands it and gives a classification: PROCEED, PIA REQUIRED (Privacy Impact Assessment), DPIA MANDATORY (data protection impact assessment) or STOP. Three status lines follow:

```
**House trigger met?** [Yes / No]
**GDPR mandatory DPIA trigger?** [Yes — [trigger] / No / N/A (GDPR not in footprint)]
**Privacy policy conflict?** [None / Yes — [specific conflict]]
```

The house trigger is the team's own criterion for requiring a PIA.